A plugin, as Anthropic's create-cowork-plugin skill for Claude Cowork defines it, is a self-contained directory that extends Claude's capabilities with skills, agents, hooks and MCP server integrations. The layout uses these paths under the plugin's root folder:

```
.claude-plugin/plugin.json
skills/skill-name/SKILL.md
skills/skill-name/references/
agents/
.mcp.json
README.md
```

`plugin.json` is the manifest, `agents/` holds subagent definitions as `.md` files, `.mcp.json` holds MCP server definitions, and `README.md` documents the plugin.